Summarized thinking is available from Claude Haiku 5.5 only on request. By default the model's thinking text is omitted from Claude API responses, a change from Claude Haiku 4.5. To get the summary, set `thinking.display` to `"summarized"`. Adaptive thinking itself stays on by default on Claude Haiku 5.5, so the model can think, and `thinking` blocks can appear, whether or not the display setting is used.